`Switched to tab {tab_id}` and `Closed tab {tab_id}` are the success texts for `switch_tab` and `close_tab` in the browser use tool (`browser_toolset_20260801`) on the Claude API. The API takes the identifier from the call's own `input.tab_id` and renders it into the text Claude receives. For that reason the value has to meet the limits on tab identifiers: non-empty, at most 4,096 characters, and free of control characters and Unicode line or paragraph separators. When Claude's value breaks one of them, your executor returns an error result instead of a `browser_state` tab report.